The `update` method under `client.beta.organization.claude_tag.bundles.plugins` in the Python SDK takes a Claude Tag Bundle's ID and a `plugin_ids` list, which replaces the Bundle's existing list. A Bundle loads plugins into Claude's Slack sessions. Omitted plugins are removed, so start from a fresh read.

```python
client = anthropic.Anthropic()

result = client.beta.organization.claude_tag.bundles.plugins.update(
    "capp_011CZkZjLP1cWxj5EtMmdgbq",
    plugin_ids=["plugin_01Hq3vX8kZcN2mB7pR4tY9wL", "plugin_01Mr2wP7sU3aJ8vX5cY6nS9t"],
)
print(result.plugin_ids)
```

The response's `plugin_ids` is the new list. The Claude Tag API is in beta, for Claude Enterprise organizations only.